**`plugin_id` in Get Plugin Usage**

Despite its name, `plugin_id` on rows from the Claude API's Get Plugin Usage endpoint (`/v1/organizations/analytics/plugins`) does not currently hold the plugin's ID. It carries the same value as `qualified_plugin_name`, the plugin and marketplace name such as `serena@claude-plugins-official`, and it can be null. A future API version will change the field so that it returns the plugin's ID. At that point the ID now found in `organization_plugin_id` moves to `plugin_id`.